**Claude and I have settled on a list of editing rules. How do I make it reusable, so a short command applies them?**

Ask Claude to turn the rules into a skill, which is a set of written instructions that Claude opens when a job matches it. Stay in the same chat where you agreed on the rules, and name the phrase that should trigger it:

```
Make a skill so that when I say "edit for clarity" it follows those rules.
```

Here "edit for clarity" is the trigger phrase, the words you will use later to call on the rules. If Claude can't save skills for you, ask it for a step-by-step guide instead.